**Q: I'm new to this. I have a page open right in front of me, but Claude in Chrome acts like it can't see anything on it. What do I try?**

Three checks apply when Claude in Chrome can't see a webpage:

1. Refresh the page.
2. Make sure the Claude in Chrome extension is enabled.
3. Check that you have granted permission for the site you're currently on.

Timing can also be the cause. Some sites with heavy JavaScript need a moment to load fully, so if the page is still loading, give it a little time and then ask Claude again.